Knitters bring two kinds of request to a craft shop's chat assistant. Some ask, "Which yarn can replace one that was discontinued?" Others paste a link to a pattern and want the materials list read from that page. The developer wonders whether one Claude API tool does both jobs.

There is a tool for each. The web search tool, named `web_search`, lets Claude search the web, which fits the open question about yarn. The web fetch tool, named `web_fetch`, lets Claude retrieve page content, which fits the pasted pattern. Since the assistant receives both kinds of message, one request can list the two together:

```json
[
  { "type": "web_search_20260318", "name": "web_search" },
  { "type": "web_fetch_20260318", "name": "web_fetch" }
]
```

Both run server-side, so the shop's code only declares them in `tools`.